**Reviewing a skills request that lists a skill but no tools**

During code review, a Python call to `client.messages.create(...)` turns up with `docx` under `container` and no `tools` argument. That request is incomplete. Agent Skills on the Claude Messages API, Claude's loadable bundles of instructions and files, do their work by executing code in the container, which takes the code execution tool. The fix is to send both arguments together on every request:

```python
container={"skills": [{"type": "anthropic", "skill_id": "docx", "version": "latest"}]},
tools=[{"type": "code_execution_20260521", "name": "code_execution"}],
```